**How to turn intent.md into spec.md with Claude**

These steps follow the requirements and design play of Claude Academy's AI-native SDLC playbook. They are written for a product owner, who needs Claude access but no engineering skill. Before starting, have an approved intent.md (the record of what was asked for) and your organization's brand, security, compliance and UX policies written as skills.

1. Open a Claude session with the organization's skills available and attach intent.md.
2. Send a prompt that points at the intent, names the constraints and demands flagged concerns. The playbook's example reads:

```
Read the attached intent.md and produce a requirements and design spec for integrating it into our existing codebase. Apply the skills available to you so the plan conforms to our brand guidelines, security policies and UX standards. Document the spec fully as spec.md, ready to hand to the engineering team. Describe clearly any areas of concern, especially where you cannot satisfy contradicting policies.
```

3. Review spec.md, the requirements and design spec that comes back, against your idea. Ask whether it solves the stated problem, and whether each open question from intent.md is either answered or carried forward.
4. Work through the flagged concerns first, because they are the points an analyst would have escalated. Settle each one with its policy owner before engineering sees the spec.
5. Commit spec.md alongside intent.md. Together the two files show what was asked for and what was decided.
6. Decide whether the spec and intent progress to build. Consult a technical lead for anything your organization classes as higher risk. A human teammate always makes this call, and accepting the spec starts the plan mode play in Stage 3: Build.